**Three fixes for tool time that live in your own code**

*Experienced backend engineer:* Our Claude API agent calls a geocoding tool. It often resolves the same addresses again, it sometimes hangs, and everything waits on it. What's the checklist on my side?

*Answer:* Each symptom has a matching fix:

1. **Repeated addresses:** cache the results of repeated lookups and return the stored answer the next time.
2. **Hangs:** put a timeout on the tool.
3. **Everything waiting:** move the slow tool off the critical path, the chain of steps that determines when the task finishes. This works only where the task allows it, so check which steps truly need the geocode first.

All three are application changes. Async tools are a further option for a slow custom tool: you answer the call at once and Claude keeps working while it runs.